Reaching Apple Notes, Reminders, Calendar, Contacts, Messages and Mail from Claude by way of Outliner Pro on a Mac takes a different route inside Claude Code than outside it. Claude Code users have a command called outliner, while every other place relies on a connector, the Outliner connector. Both routes belong to Outliner, a plugin in the Claude marketplace.